**What a streamed request to Claude returns**

Streaming changes the shape of what comes back from a Claude API call. As soon as the request arrives, Claude sends an initial response indicating that it has received the request and is starting to generate text. A series of events follows, and each event holds a small piece of the overall response. For the prompt "What is quantum computing?", the events might carry "Quantum", "computing" and "is". The initial response and every later event belong to one single request to Claude.